Site managers use a construction punch-list assistant all day, and its conversation keeps growing. The developer wants a shorter history but needs Claude to keep its reasoning about the units inspected in the last hour.

On-demand compaction in the Claude API fits this goal on models with preserved thinking, such as Claude Opus 5.6. The API writes the summary itself, and recent turns keep their thinking as long as the conditions for kept thinking are met.

Two edits follow. The compaction block that the API returns becomes the first item in `messages`, and the messages it summarizes are deleted from the array.

If the bulk comes from old tool results, such as earlier inspection lookups, and the dialogue itself can stay, context editing is the feature for clearing them.